When pinning the key behind today's checkpoint signatures on the beta Access Transparency transparency log, the SHA-256 fingerprint to record is `1dff5fe420d49743fe444a04fc17f818eea856699dec2ebbc24df15602c74a58`. A checkpoint is the signed statement with which Anthropic commits to every entry in an organization's log. The key with this fingerprint uses `ecdsa_p256_sha256`, began signing on 2026-08-17, and has the status of current signing key in Anthropic's published key fingerprints table, where it appears under key hash `1dff5fe4`.